Shahboz Ibragimov, a business development representative on Anthropic's Japan team, credited most of his Nakama fleet's efficiency to how he designed it on Claude Managed Agents. Each agent has one job, so its instructions stay focused on that job. Each working agent runs on a schedule, so it wakes up, does its pass and stops. The agents also share memory, which means a correction made once is reused everywhere.